Publishing a story, carousel, Reel or image post to Instagram from Claude is possible, and so is removing media that has already been published. Comments on Instagram can be answered, hidden, unhidden or deleted as well. The connector behind these actions is Windsor.ai for Social Media, whose listing says that Claude seeks the user's confirmation before any change runs.